A software consultancy organizes staff by client project and wants the same teams mirrored in its Claude Enterprise (claude.ai) organization. The developer already has Admin API code that lists members without any beta header and plans to reuse it for team rosters.

One addition is needed. In the user management beta released on July 14, 2026 for all Claude Enterprise organizations, the Admin API could manage groups and their membership and read custom roles, and those requests required this header:

```
anthropic-beta: ce-user-management-2026-07-13
```

Member and invite requests took no beta header, which explains why the existing code ran without one. Custom roles were offered for reading, while groups could be managed.

The consultancy also wants a page that only displays the rosters. An Admin API key with the `read:org_audit` scope could call every user-management `GET` endpoint, which suits that read-only page.